Can a Claude API call stay in a cloud sandbox with `limited` networking because it has never returned an error? Not necessarily. It may be a restricted call whose error hasn't reached that sandbox yet, in which case it still has to be moved out. The reason is how the Claude API restrictions in Claude Managed Agents (beta) take effect, with some of their errors arriving at sandboxes in stages.